**Design note: logging lazily loaded instructions in Claude Code**

*Goal.* Our rules under `.claude/rules/` and our nested `CLAUDE.md` files load partway through a Claude Code session, and we want to know which file access pulled each one in. We will record this with a command hook on `InstructionsLoaded`, the event that fires when an instruction file is loaded into context.

*Filtering.* For this event, Claude Code tests the hook's matcher against the `load_reason` input field. The following value fires only for lazy loads:

```json
"matcher": "path_glob_match|nested_traversal"
```

We rejected `"matcher": "session_start"`, which fires for files loaded at session start, because those loads aren't the ones we are studying.

*What to record.* Command hooks get their JSON input on stdin, so the handler appends it whole:

```bash
#!/bin/bash

cat >> ~/instructions-loaded.log
```

When we read the log, `trigger_file_path` answers the main question, since on lazy loads it gives the path of the file whose access triggered the load. The `globs` field lists the patterns from the rule's `paths:` frontmatter and is present only when the reason is `path_glob_match`, so analysis must tolerate its absence. The `parent_file_path` field, the instruction file that included the loaded one, belongs to `include` loads, which this matcher doesn't select.

*Limits.* The hook runs asynchronously and exists for observability. It supports no blocking and no decision control, so this design can report an unwanted load but can't prevent one.